**Decision guide: when does the privacy-legal profile say to escalate?**

The escalation table in the practice profile template of the `privacy-legal` plugin, part of Anthropic's `claude-for-legal` repository, covers five kinds of issue. Two always escalate and three escalate on conditions. GC means general counsel and DPO means data protection officer.

1. **Has a regulator made contact?** Escalate at once to the GC and the user. The condition is "Always".
2. **Is a breach suspected?** Escalate at once to Security, the user and the GC. This row is also marked "Always".
3. **Is it a routine data subject access request (DSAR)?** It stays with the handler unless it has unusual scope, involves a litigation hold, or points to a potential dispute. The handler is named under "DSAR process", which also records rough monthly volume, the identity verification method, each system holding user data (prod DB, analytics, support tickets and backups are the examples), and the internal response SLA. Before committing to that SLA, the template says to research the applicable regulatory deadlines for every regime in the company's footprint and to cite primary sources.
4. **Is it a customer data processing agreement (DPA) under negotiation?** Send it to the GC once terms go beyond the fallbacks in the DPA playbook.
5. **Is it a privacy impact assessment (PIA) for high-risk processing?** Biometric data, children or automated decisions send it to the GC or DPO. The usual approver appears under "PIA house style", which records who signs off, what triggers a PIA (new data collection or a new vendor, for instance), the typical depth, and the format taken from the team's seed PIA.